A beverage distributor's platform group is tired of chasing each squad for logs. Route planners, sales assistants and stock forecasters all call the Claude API, and the group wants one central place to oversee them.

OpenTelemetry tracing sends a record of each Claude request to a platform that accepts the OpenTelemetry Protocol (OTLP). Two of Anthropic's partners are described as control planes. Snowflake is an agentic control plane with built-in observability and governance. Databricks is a unified AI control plane for observability and evaluation. Governance points the group toward Snowflake's description, and evaluation toward Databricks'.

API tracing suits many squads because it covers any client, including the OpenAI SDK. An Admin adds the destination in the Claude Console or with the Admin API. API tracing supports the Claude API, Claude Platform on AWS and Claude Models on Google Cloud (Anthropic managed).